The Claude API bill for Diego's support-ticket app has climbed, and he has been tweaking prompts and models all at once with no idea which edit helped.

Claude Code 2.1.247 (August 26, 2026) added a command suited to this:

```
/claude-api cost-optimize
```

It profiles an existing project's Claude API spend and then works through the cost levers one measured change at a time. The levers are caching, token hygiene, batch, effort and model choice. Because changes are measured singly, Diego can see what each one contributes.

His admin colleague benefits from the same release, which updated the `/claude-api` skill with Admin API coverage: organization members, invites, workspaces, API keys, rate limit reports, workload identity federation and CMEK.